The default `python3` interpreter (Python 3.11) is the only one that carries the pre-installed common libraries in a Claude Managed Agents (beta) cloud sandbox. For data work these include NumPy, pandas, and Matplotlib. For documents they include openpyxl, python-docx, python-pptx, and pypdf. Python 3.10, 3.12, and 3.13 are present in the container, but those libraries are not installed for them.